Ravi administers a shared TypeScript agent built on the Claude Agent SDK. One model is off limits for his team's project, and he also keeps a short set of tips for each model that the team does use, which people paste in by hand after switching.

Two hooks, which are callbacks run on agent events, replace that routine. `PreModelSwitch` fires on a requested model switch before it happens, and it can block the switch, so Ravi uses it to stop moves to the specific model. `PostModelSwitch` fires when the session's model changes, including an automatic fallback, so it can give Claude model-specific guidance for the new model even when nobody asked for the change.

He registers each under its own key in the `hooks` object of `options`. Both events are TypeScript-only and unavailable in the Python SDK.